**What should my handler do if it sees the same slow tool request again?**

*Beginner here. My tool provisions a server, and I send the outcome later using async tools on the Claude Messages API. Surely Claude always uses that outcome?*

Almost always, but in rare cases Claude calls the same tool again and doesn't use the late result, which is the `tool_result` you send after the first one with `status: "running"`. A second provisioning run would cost money and change your system, so make a repeat call safe.

When the repeat arrives, don't start the work again. Return the job that's already running, or return its stored result if it has finished. The same precaution applies to any async tool where a second run would cost money or change something.